**How to send a single low-stock alert with StockPilot's notify-templates skill**

These steps follow the notify-templates skill from the StockPilot inventory-agent workshop in the anthropics/cwc-workshops repository. The skill treats a notification as a template fill rather than creative writing, so Claude does the work itself and does not spawn a subagent.

**Step 1. Get the data.** Claude uses values it already has. If it lacks them, one read fetches what is needed.

**Step 2. Fill the template.** The low-stock Slack alert names the SKU and product, gives three stock figures and closes with an action line:

```
:warning: *Low stock* — {{sku}} ({{product_name}})
On hand: {{on_hand}} · Reorder point: {{reorder_point}} · Days of cover: {{days_cover}}
{{action_line}}
```

**Step 3. Choose the action line.** There are two options. One reports a purchase order (PO): `PO {{po_id}} placed for {{qty}} units (ETA {{eta}})`. The other is `Awaiting review — {{reason}}`.

**Step 4. Append to the outbox.** The outbox is the file `/mnt/user/sinks/outbox.jsonl`, which holds one JSON object per line. Claude writes to it directly through Bash:

```bash
python -c 'import json; print(json.dumps({"channel": "ops", "sku": "SKU-0012", "message": "..."}))' \
  >> /mnt/user/sinks/outbox.jsonl
```

The call to `json.dumps` matters because it escapes the newlines in the message. A raw `echo` would break the JSONL.

Counting the steps that touch the outside world gives at most one read and one append. The skill puts the limit this way: "If you're making more than two calls to send a notification, you've over-engineered it."